Past-chat search in Claude Duet lets it pick up context from earlier work so you don't have to repeat yourself. Claude Duet is a research preview of Claude that you message like a person, offered on Pro, Max, and Ultra plans through a waitlist. The search covers two sets of conversations: your Claude Duet chats, and your chats in Claude that are outside of projects. Deleting a chat removes it from the search.